**Q: To turn on computer use, do I have to write out a giant tool definition covering every click, keypress and scroll that Claude might want?**

You don't. Enabling Claude's computer use takes only a minimal, special tool schema (the description of a tool that you send with your request). That small schema is automatically expanded behind the scenes into a detailed specification of all the computer interaction capabilities Claude needs. The expanded version tells Claude it can perform actions like mouse movements and clicks, keyboard input and key combinations, screenshots, and scrolling. You send the short form, and the conversion into the comprehensive interface happens without you writing it. Your server still has to execute the actions Claude requests.